The `/source` command in the private-equity plugin of Anthropic's anthropics/financial-services repository takes a sector or criteria as its argument. Its argument hint supplies an example:

```yaml
argument-hint: "[sector or criteria, e.g. 'industrial services in Texas $10-50M']"
```

When the user provides criteria, the command tells Claude to use them for deal sourcing. When none are given, Claude is told to ask the user for four things: sector, size, geography, and deal parameters.